**Specification: a history-trimming step for a compacting Claude API agent with async tools**

*Scope.* Our agent runs a manual loop on the Messages API, uses async tools (slow calls answered right away with `status: "running"`, with the real result sent later), sets `pause_after_compaction`, and runs with preserved thinking. A teammate proposed a step that trims `messages` between requests. Preserved thinking involves a prefix check that some edits can fail, so this specification limits what the step may touch.

*Allowed traffic.* The loop may send a running result and, later, a late result. Both pass the prefix check, so async tools and preserved thinking can be used together.

*Edits the step must not make.*

1. After a compaction summary, it must not drop or change a call that was still running at that point, nor that call's most recent result before it.
2. It must not change a result that precedes a response containing a thinking block.
3. It must not add the wait tool entry or edit it.

These three are known examples of edits that can fail, and others may exist, so an edit missing from the list is not thereby approved. The outcome of a failed check depends on the model, which means behavior observed on one model cannot be assumed for another.

*Compaction turns.* Since `pause_after_compaction` is set, a response can stop with `stop_reason` equal to `compaction`. The loop treats it as a continuing turn, like `pause_turn`: it appends the full `response.content`, runs no tools (tools run only at `tool_use`) and sends the next request. The trimming step leaves that turn intact.